**A display switch blocked by a job that is still running**

Devon has Claude Code running a long test suite in a background shell while he reviews a patch. He tries to move to the fullscreen display, and Claude Code answers:

```text
Cannot switch renderers while work is running in the background
```

The `/tui` command changes the renderer, fullscreen or default, by restarting the Claude Code process. A restart would abandon background work such as Devon's shell or a running subagent, so Claude Code refuses the switch and saves nothing.

Devon has two ways forward. He can wait until the test suite finishes, or he can run `/tasks` and stop the work there. Once that work has ended, he runs `/tui fullscreen` again, or `/tui default` if he was switching back.